The bill for a board-game rules assistant did not drop, although its developer had asked the Claude API to reuse the long rulebook between requests. The Python code writes the current time on the first line of the system prompt, just above the rules.

That line defeats prompt caching, the Claude API feature that caches large context to reduce costs. Caching is a prefix match: the request is matched from its start, and any byte change anywhere in the prefix invalidates everything after it. A new timestamp at the top therefore invalidates the unchanged rulebook that follows.

The fix is to remove the `datetime.now()` value from the system prompt so that the text is identical on each call. A UUID there causes the same problem. To check the result, the developer prints `response.usage.cache_read_input_tokens`, the tokens served from cache. Zero across repeated identical-prefix requests means something is still changing.